**`"!org:<repository>/**"` in a Claude Approvals organization policy**

`"!org:<repository>/**"` is the `paths` entry that excludes a repository from an organization policy in Claude Approvals, the GitHub check that reports who still has to approve a pull request. Add it in the policy's config repository, and add it to every organization rule, alongside the paths the rule already lists:

```yaml
paths:
  # the rule's existing entries stay here
  - "!org:<repository>/**"
```

Replace `<repository>` with the repository that you want to exclude.